**The `user.message` event**

`user.message` is the event type that kicks off work in a Claude Managed Agents (beta) session. It is sent with the Python SDK method `client.beta.sessions.events.send`, which takes the session ID, the `betas` list and an `events` list. The event's `content` is itself a list of blocks, and a text block has `"type": "text"` with the instruction in its `text` key.

```python
BETAS = ["managed-agents-2026-04-01"]

client.beta.sessions.events.send(
    session.id,
    betas=BETAS,
    events=[
        {
            "type": "user.message",
            "content": [{"type": "text", "text": "Build a proposal for Meridian Health."}],
        }
    ],
)
```